# Briefing: Where the Numbers in a `/review-fi-portfolio` Report Come From

**Subject.** The report written by `/review-fi-portfolio`, a command in the partner-built LSEG Financial Analytics Plugin (repository anthropics/financial-services).

**Layout.** Claude is instructed to open with the portfolio summary metrics and to follow with sections on composition, cashflows and risk analysis. In full, the report presents those summary metrics, composition breakdowns, a cashflow waterfall, a scenario P&L (profit and loss) table with risk contributors, and curve exposure.

**Process.** Writing the report is the last of seven steps. Before it, the command gathers the portfolio's holdings, prices all the bonds, enriches them with reference data, projects cashflows, runs scenario analysis and adds curve context.

**Portfolio-level figures.** The pricing step has Claude call `bond_price` with every identifier in the portfolio. For each bond it extracts clean and dirty price, yield, duration, convexity, DV01 and currency. DV01 measures how much a bond's value changes when rates move by one basis point, a hundredth of a percentage point. Yield and duration are aggregated as weighted figures, while DV01 and market value are reported as totals.

**Cashflow waterfall.** This comes from `yieldbook_cashflow`, which Claude calls bond by bond. The projected flows are combined into quarterly periods, and the command asks Claude to flag any period in which maturities are concentrated.

**Curve exposure.** In the sixth step Claude calls `interest_rate_curve` for the portfolio's primary currency. Against that yield curve it computes a spread for each bond, and it assesses the curve environment.